**Q: What fields can an `Agent` tool call carry in the TypeScript Agent SDK? Can it pick the model?**

It can. The `Agent` tool launches a new agent for complex, multi-step tasks, and its input type is `AgentInput`. Only the `description` and `prompt` strings are required. The optional fields are `subagent_type`, `name`, `run_in_background` and three with fixed values:

* `model`: `"sonnet"`, `"opus"`, `"haiku"` or `"fable"`
* `effort`: `"low"`, `"medium"`, `"high"`, `"xhigh"` or `"max"`
* `isolation`: `"worktree"` or `"remote"`

```typescript
const input: AgentInput = {
  description: "Review tests",
  prompt: "Find gaps in the test suite",
  model: "fable",
  effort: "xhigh",
  isolation: "worktree"
};
```

The `team_name` field is deprecated and ignored. The `mode` field is also deprecated, and it is ignored on Claude Code v2.1.212 or later.